The `json` argument of this Python `httpx.post` call is the body of a pushed authorization request in Sign in with Claude (beta):

```python
response = httpx.post(
    f"{AUTH}/v1/oauth/par",
    json={
        "response_type": "code",
        "client_id": CLIENT_ID,
        "redirect_uri": REDIRECT_URI,
        "scope": "openid email",
        "state": state,
        "nonce": nonce,
        "code_challenge": code_challenge,
        "code_challenge_method": "S256",
        "client_assertion_type": JWT_BEARER,
        "client_assertion": client_assertion(),
    },
)
```

`AUTH` is `https://auth.claude.com`, while `CLIENT_ID` and `REDIRECT_URI` belong to your app. `JWT_BEARER` is a constant for the assertion type, and `client_assertion()` is your function that returns the short-lived JWT from your identity provider. A public client has no such JWT, so it removes the last two fields.